**The `streamEvent` event (Anthropic TypeScript SDK)**

`streamEvent` is an event on `MessageStream`, the object that `anthropic.messages.stream()` returns. It fires when a stream event is received from the API and is not fired when it is not streaming. The handler takes the `MessageStreamEvent` and a snapshot, which is an accumulated `Message` built up progressively over events. If an event has a type that the installed SDK version doesn't know, it is passed through as received and the snapshot stays unchanged. Nothing that arrives before `message_start` fires it.

```ts
.on('streamEvent', (event: MessageStreamEvent, snapshot: Message) => …)
```